Six hundred passenger messages about umbrellas, laptops and prams make up the test set for a railway's Claude-powered lost-property assistant. The service manager must approve it and will clearly never read the whole thing.

The `/claude-api build-eval` workflow normally has the app's owner read every input of an eval (the examples that the app is run and graded on), and it targets fifteen to a hundred inputs for a first one. A big set gets a different arrangement. The owner reads a stratified sample, meaning a selection drawn from each kind of case in the set, and programmatic checks are relied on for the rest.

For the railway, the developer draws messages from each category, gives that sample to the manager to read, and covers the unread remainder with checks run in code. Work still waits for the manager's yes.